**Q: I opened an old session in Claude Code and there's a weird line in it: `[Unsupported tool content removed]`. Did something break? Should I fix anything?**

There's nothing to fix. When Claude Code connects directly to the Anthropic API and loads or previews a saved session, it strips out tool content that the Anthropic API won't accept. Where the removed content sat between two thinking blocks, it leaves this placeholder:

```text
[Unsupported tool content removed]
```

The session carries on without that content, so you can keep working as usual. This cleanup arrived in v2.1.246. Earlier versions don't remove the content, and a resumed session on them failed with a 400 error on every turn.